Why can one key delete a new projects experience project in a sibling organization while another cannot? In the Claude Compliance API, the answer lies in how each key was made. Deletion anywhere under the parent organization is possible with keys from admin.claude.com and with most, though not all, older keys that work across all organizations. Deletion confined to the organization of creation is the rule for a Compliance Access Key made in claude.ai after June 2026.